**Tokio's `time` feature and Claude Message Batches in Rust**

The `time` feature of the Tokio crate is what `tokio::time::sleep` requires. Programs that use the Anthropic Rust SDK with Claude's Message Batches API call that function to wait between one status check of a batch and the next. Enable the feature in the project before writing the polling loop:

```sh
cargo add tokio --features time
```

After that, a 60-second wait is `tokio::time::sleep(std::time::Duration::from_secs(60)).await;`.